An approved command in Claude Code can still fail with an error, because approval and limits are two separate stages. Whether a shell command runs at all is settled first, by your permission rules and permission mode; you may be asked in Manual mode, while auto mode can approve it unprompted. Once it is running, the operating system by default permits or blocks its file writes, and Claude Code checks the websites and servers it contacts. That second stage, applied after permissions, is Bash sandboxing.